**Q: I'm new to MCP. How can I make my build go red if my server is down or someone accidentally removes the `get_weather` tool?**

List the tools with the MCP Inspector CLI in JSON format and let `jq -e` check for the name:

```bash
set -euo pipefail

mcp-inspector --cli --config ./ci-servers.json --server my-server \
  --stored-auth-only --method tools/list --format json \
 | jq -e '.result.tools | map(.name) | index("get_weather")' > /dev/null
```

The `--config` and `--server` flags pick a named server from a file. `--stored-auth-only` stops the CLI from starting an interactive OAuth sign-in, which a CI job can't complete. The `jq` filter looks for `get_weather` among the tool names. Under `set -euo pipefail`, the build fails both when the server can't be reached and when the tool isn't exposed.